For a coding bootcamp's final week, an instructor builds a surf-forecast bot that remembers each student's favourite breaks from one chat to the next. He also writes a quiz on the feature behind that recall, and one true-or-false item reads: "This feature is HIPAA eligible."

The answer key should say true. The feature is the Claude memory tool, through which Claude stores and retrieves files under `/memories` across conversations while the application carries out each file operation on its own storage. It is HIPAA eligible when used as the `memory` tool on `/v1/messages`, the Messages API endpoint, and that is the only endpoint listed as applicable.

A companion question about zero data retention needs a longer answer. The memory tool is eligible for that too, but restrictions apply to Covered Models.